Base64 image sources, which place an encoded image inside the body of a Claude Messages API request, have a drawback in multi-turn conversations and agentic workflows. Each request resends the complete conversation history, and an embedded image is part of that history. Its full bytes therefore go out with every later turn, not only with the turn that introduced it. Request size and latency can rise significantly as the conversation lengthens.